**How to manage organizational groups with the Zoom Workforce Management API**

These steps follow `workforce-management.md`, the endpoint reference in the rest-api skill of the Zoom plugin in Anthropic's knowledge-work-plugins repository. Five operations deal with organizational groups, and they use two paths.

1. Build the URL. Start from the base URL `https://api.zoom.us/v2` and append the endpoint path. Like every path that the reference lists, both organizational group paths start with `/workforce-management/`.

2. Look up the scopes before implementing. The reference warns that scope names are set operation by operation and are frequently granular, so the exact scopes for each call should be confirmed on its Zoom API Hub operation page.

3. Use the collection path to fetch several groups or to add one. A GET there runs the operation `getMultipleOrganizationalGroups`, which gets multiple organizational groups, and a POST runs `createOrganizationalGroup`, which creates one.

```http
GET  https://api.zoom.us/v2/workforce-management/organizational-groups
POST https://api.zoom.us/v2/workforce-management/organizational-groups
```

4. Use the single-group path for one particular group, replacing `{organizationalGroupId}` with that group's identifier. GET retrieves the group (`getOrganizationalGroup`), PATCH updates it (`updateOrganizationalGroup`), and DELETE deletes it (`deleteOrganizationalGroup`).

```http
GET    https://api.zoom.us/v2/workforce-management/organizational-groups/{organizationalGroupId}
PATCH  https://api.zoom.us/v2/workforce-management/organizational-groups/{organizationalGroupId}
DELETE https://api.zoom.us/v2/workforce-management/organizational-groups/{organizationalGroupId}
```

Creation is therefore the one write operation on the collection path, while updating and deleting both need an `organizationalGroupId` in the URL.